**Q: I'm nervous about returning an error to cut off one custom tool call. Won't that take down everything else the agent has going?**

It won't. In a Claude Managed Agents session with async tools (beta, header `managed-agents-2026-04-01`), you end a custom tool call early by sending a `user.custom_tool_result` event with `is_error` set to `true`. The error goes to the script that made the call, and the agent's other scripts continue.

One case needs a different action. If the call is still waiting for your confirmation, don't send a result for it. Deny the call instead. So check the call's state first: a call that awaits confirmation gets a denial, and a call that your code is running gets stopped and answered with the error result.